# Troubleshooting: a member stopped getting their group's settings (Claude for Government)

**Symptom.** A person belongs to a directory group (a group pushed from your identity provider over SCIM) that has its own Config values, perhaps even locked ones, yet those values don't apply to them.

**Likely cause.** Claude for Government never merges the settings of several groups. Each person gets the settings of one group only: the highest-priority group they belong to that has any configuration. Their other groups are ignored. A group counts as configured for a person as soon as a single setting is set or locked for it, whether as a tenant-wide group setting or as an organization group setting in that person's organization.

**Why it can change suddenly.** Once a higher-priority group gains configuration for someone, it displaces the group that applied before. Everything from the lower-priority group stops applying, and a lock gives no protection against this. Three other events can switch the applicable group in the same way:

- someone removes the last setting from a group,
- the priority order changes,
- the person's memberships change in the identity provider.

**How to check.** Open **Settings > Config** in the admin portal and select **Compare config across levels**, which lays out every setting side by side over the full chain of levels. Type the person's name into the search box above the table to see what applies to them, then select a row to trace how its final value was reached.

**Who can change the order.** A tenant administrator sets group priority on the Identity and access page. It cannot be reordered at the organization level, so an organization owner has to take the request to a tenant administrator.